An execution thread that runs inside a Managed Agents `session` has its own object type in the Claude API beta. When you request one thread by its session ID and thread ID through Get Session Thread (`GET /v1/sessions/{session_id}/threads/{thread_id}`), the response body is that thread object. Its type is named `BetaManagedAgentsSessionThread`.